**Correcting the context window that Claude Code assumes**

Claude Code works from an assumed context window size for whichever model is active. If that assumption needs correcting, as it can with a gateway or custom model ID, you can supply your own size. The environment variable for doing so is `CLAUDE_CODE_MAX_CONTEXT_TOKENS`. Keep one caveat in mind: the way Claude Code resolves the model ID determines how your value is applied. A sample entry in `~/.claude/settings.json`, with an illustrative number:

```json
{
  "env": {
    "CLAUDE_CODE_MAX_CONTEXT_TOKENS": "128000"
  }
}
```